**How to stream a Managed Agents session's events on Amazon Bedrock with curl**

Stream Events is the beta endpoint that delivers a Managed Agents session's events as server-sent events when the session runs on Amazon Bedrock. To open the stream from a shell, set five environment variables first: `AWS_REGION`, `SESSION_ID`, `AWS_ACCESS_KEY_ID`, `AWS_SECRET_ACCESS_KEY` and `AWS_SESSION_TOKEN`. Then run:

```bash
curl https://bedrock.$AWS_REGION.amazonaws.com/anthropic/v1/sessions/$SESSION_ID/events/stream \
    -H 'anthropic-version: 2026-10-21' \
    -H 'anthropic-beta: managed-agents-2026-04-01' \
    --aws-sigv4 "aws:amz:$AWS_REGION:bedrock" \
    --user "$AWS_ACCESS_KEY_ID:$AWS_SECRET_ACCESS_KEY" \
    -H "x-amz-security-token: $AWS_SESSION_TOKEN"
```

Each part of the command has one job.

1. The URL selects what to read. The request is a GET, the AWS region sits inside the hostname, and the session ID sits inside the path before `/events/stream`.
2. Two Anthropic headers go with the request: `anthropic-version` set to `2026-10-21` and `anthropic-beta` set to `managed-agents-2026-04-01`.
3. The `--aws-sigv4` option makes curl sign the request with AWS Signature Version 4 (SigV4). Its value names the region a second time and ends with the service name, `bedrock`.
4. The `--user` option carries the access key ID and the secret access key, joined by a colon.
5. The last header, `x-amz-security-token`, carries the AWS session token.

When you write the code that consumes the stream, remember that the result of a built-in tool call can arrive either as a `user.tool_result` event or as an `agent.tool_result` event. Handle both types.